A developer is building an internal assistant for a logistics company. It can already call about 400 functions, covering shipments, invoices, warehouses and drivers, and every team wants to add more. All of those definitions sit in front of the model on each request, even when a user only asks where one parcel is.

The tool search tool on Claude Platform fits this case. It lets Claude work with hundreds or thousands of tools by discovering and loading them on demand, so the full set of definitions does not enter the context window up front. The developer adds a search tool such as `tool_search_tool_bm25_20251119` to the Claude API request's `tools` list and marks the rarely needed tools with `defer_loading: true`. Claude then searches the catalog and loads only what the parcel question requires. The feature is stable and available on Claude 4.5 and later models.